**An enrollment target without a calculation**

A protocol can still receive an enrollment target when the sample size script does not complete, but the figure then comes from the enrollment of comparable trials gathered in Step 1 research. Such a target must carry a prominent warning with three parts: no calculation could be performed, the similar trials are listed by their NCT numbers, and a biostatistician has to review and validate the result. This failure path belongs to Step 4 of the clinical-trial-protocol skill in anthropics/healthcare.